The deprecation of Claude Opus 4.5 was announced on November 23, 2026, along with a retirement date on the Claude API of January 22, 2027. Two model IDs were covered:

```
claude-opus-4-5-20251101
claude-opus-4-5
```

Anthropic recommended Claude Opus 5.5 as the model to migrate to. The January date is specific to the Claude API, and Model deprecations shows which dates apply on other platforms.